**When Anthropic recommends Claude Code hooks**

Hooks, the handlers Claude Code fires on lifecycle events, were Anthropic's recommendation for anything that should happen deterministically. The June 18, 2026 article "Steering Claude Code" listed running linters after edits, posting to Slack on completion, and blocking specific commands before they execute. For blocking, a `PreToolUse` hook can inspect any tool call and exit with code 2 to deny it.